**Reaching a warehouse's own stock system**

A furniture retailer's agent needs stock counts from an in-house inventory database. File and shell tools alone don't express that lookup, and the backend team already has a function that performs it. A second team keeps its shipping operations on an MCP server.

Claude Managed Agents (beta) handles the two cases differently. For the inventory lookup, define a custom tool, which is a user-defined tool. Claude does not execute it. Claude emits a structured request, the retailer's application runs the lookup separately and returns the result, and Claude continues the task with it. A custom tool is declared in the agent's `tools` with `"type": "custom"`, a `name`, a `description` and an `input_schema`.

For the shipping operations, use the MCP connector instead of custom tools. The connector is how a Managed Agent receives tools from an MCP server.